**`server: "github"` in Claude Desktop on 3P**

A `managedMcpServers` entry with `server` set to `github` turns on the bundled GitHub connector in Claude Desktop on 3P. The in-app configuration window calls it **GitHub**. Its optional `clientId` field takes a GitHub OAuth app client ID, and device flow must be enabled on that app. If `clientId` is blank, people connect with their GitHub CLI sign-in; older versions drop an entry without `clientId`, so update them first.

```json
{ "name": "github", "server": "github", "clientId": "<oauth app client id>" }
```